**Does the permission for downloading a Zoom Phone call recording also get me its transcript?**

The transcript endpoint is listed under a different scope. In the granular OAuth scopes reference of the Zoom plugin for Claude (anthropics/knowledge-work-plugins), "Download a phone recording transcript" maps to `phone:read:recording_transcript`, which also comes as `phone:read:recording_transcript:admin` and `phone:read:recording_transcript:master`. The recording itself, fetched through "Download a phone recording", maps to `phone:read:call_recording`, again with `:admin` and `:master` variants. An integration that downloads both the recording and its transcript is calling two endpoints with two distinct scope names, one built on `call_recording` and the other on `recording_transcript`.